A tool flagged with `defer_loading` is left out of the system-prompt prefix of a Claude API request. Its definition arrives only when the model finds it through tool search, the feature that loads tools on demand. At that point the definition is appended inline to the conversation history as a `tool_reference` block. Nothing in the prefix changes during this process, and prompt caching is preserved.